An estimator tool for construction bids keeps filling its context window, and the developer is tempted to copy whatever fix a colleague used on another Claude API project. That fix may target a problem this tool doesn't have.

Claude Platform offers four approaches to tool context, and they act at different points in the pipeline. The way to choose is to find where the tokens are going and pick the approach that matches.

If definitions for 10 or more mostly idle tools load at the start, tool search fits. If chains of calls could run as one script, programmatic tool calling fits. If stable definitions repeat across many requests and cost is the concern, prompt caching fits. If early `tool_result` blocks linger after losing relevance, context editing fits.

The estimator has six tools but hundreds of stale price lookups in its history, which points to context editing.